`chat.postMessage`, called with a bot token in the `Authorization` header, is the way to reach Slack with a vaulted secret in Claude Managed Agents (beta). Vault substitution, which swaps a placeholder for the real secret as a request leaves the sandbox, covers headers and body only. A Slack incoming-webhook URL embeds its secret in the URL path, where substitution never happens, so that URL can't be vaulted. Other path-secret endpoints call for the same switch to header-based auth.